**Credentials and the conversation in `custom-connector`**

The `custom-connector` skill in Anthropic's Claude for Manufacturing plugin keeps credentials out of the conversation. They go into connector settings on the customer's side, through the customer's own secure path. If someone pastes one anyway, Claude is told to say plainly that it should be rotated because it has touched the transcript, and that nothing was done with it. Claude calls it only "the key you pasted" and never repeats any part of it. Before sending, it checks the reply for any run of eight or more of the credential's characters.